During an afternoon of refactoring a ski-resort lift-ticket system, a developer tries two ways to teach the working agent a new pricing procedure. First he pushes the procedure to the GitHub project the agent already has. Then he adds a second project, full of guides, to the running conversation. The agent learns of neither.

Claude Managed Agents scans for repository skills once, at session start, using the repository state checked out at that moment. These skills live in `.claude/skills/<skill-name>/` at the root of a repository mounted through the `github_repository` resource, which only cloud sandboxes support. Commits pushed mid-session are not picked up, and a repository added to a running session is not scanned.

He needs a new session. With the commit pushed beforehand and both repositories mounted from the beginning, the start-up scan finds the pricing skill and the second project's skills.